An accountant in Munich saves her list of wallet owners from Excel and opens it in a text editor. The values are separated by semicolons rather than commas, and she wonders whether she has to convert the file before loading it into TRES Finance.

She doesn't. The `tres-import-contacts` skill in the TRES Finance plugin for Claude Code handles CSV delimiters in two attempts. It tries a comma first. If the header row then lacks the expected columns, which are Contact Name, Contact Address and Contact Tag, it retries with a semicolon. The fallback exists because semicolons are common in European-locale Excel exports. A header line like the following is therefore found on the second attempt:

```
Contact Name;Contact Address;Contact Tag
```